**I pasted an image link into my prompt string. Is that how you show Claude a picture with the Python SDK?**

The Messages API takes a picture as its own content block. Make `content` a list of blocks in place of the plain string, with one `image` block and one `text` block:

```python
import anthropic

image_url = "https://platform.claude.com/docs/images/vision-example.jpg"

message = anthropic.Anthropic().messages.create(
    model="claude-opus-5-6",
    max_tokens=1024,
    messages=[
        {
            "role": "user",
            "content": [
                {"type": "image", "source": {"type": "url", "url": image_url}},
                {"type": "text", "text": "What is in the above image?"},
            ],
        }
    ],
)
print(message)
```

The link now sits in the image block's `source`, where the `url` type marks it as the image's address, and your question sits in the `text` block after it. Everything else (`model`, `max_tokens`, `messages`) is set as in a text-only call.